To watch sandbox violations on macOS as they happen, stream the system log filtered to the `sandbox-exec` process:

```bash
log stream --predicate 'process == "sandbox-exec"' --style syslog
```

macOS keeps a system sandbox violation log store, and tapping into it yields real-time notifications that detail the attempted action and the reason it was blocked. That mechanism is the one Claude Code relies on to detect violations, and Anthropic Sandbox Runtime (srt) uses it on macOS as well.